**One conversation, two effort levels, one cache**

A coding assistant built on the Claude API might handle a hard design question at `high` effort and then face a run of simple follow-ups that suit `low`. The goal is to switch levels while the cached start of the prompt keeps matching. Appending a system message that names the new level does this: later turns use it, and the request's top-level effort value is never touched. Anthropic calls the feature per-message effort, and it is a beta that only select Claude models support.